**How can I tell who switched browser SSO on or off for Claude for Intune across our organizations?**

Query the Compliance API with `GET /v1/compliance/activities` and inspect `parent_organization_settings_updated` activities. Within the `updates` array, an entry whose type is `claude_for_intune_browser_sso_enabled` marks a change to the parent organization setting that turns on browser single sign-on for Claude for Intune for all of the parent's organizations. `previous_value` says whether the setting was on immediately before the change, and `current_value` says whether it was on immediately after. Both are optional and may be a boolean or null, so handle missing values. The activity's `actor` field shows who made the change.

```json
{
  "type": "claude_for_intune_browser_sso_enabled",
  "previous_value": false,
  "current_value": true
}
```